An AI agent that has to handle payments, subscriptions or account data at Mollie needs the Mollie API in a form it can work with. The Mollie plugin listing in the Claude marketplace on claude.com says that the API is converted into a toolkit for agents for this purpose. The software credited with that conversion is the Mollie MCP server.